**Q: We hit error 6603 joining a customer's meeting through the Zoom Meeting SDK for Web. Is this something I can fix on my side?**

The listed fix lies with the host's side. Error 6603 is named BLOCKED_BY_HOST_ADMIN, and it means your SDK Key, the credential of your SDK app, has been blocked by the meeting host's admin. It belongs to the System Errors range of codes, 6000 and above.

According to the error-code reference in the Zoom plugin from Anthropic's knowledge-work-plugins repository, the solution is to contact the host's admin and have them whitelist the SDK Key. In your case, that means asking your customer's Zoom admin.